Mode B of tres-rollup-review, the standalone review mode of this skill in the TRES Finance plugin for Claude Code, warns that a low Check 1 (exact impact) count does not make an existing Active or Pending rollup rule useless. The pool that a running rule has already rolled up is excluded from that count. Claude therefore also counts what the rule produced:

```graphql
subTransaction(type_In: ["rollup","rollup_fee"], typeId: "<rule_id>") { totalCount }
```

Both numbers are reported: "currently matches N new sub-txs; has already produced M rollups".